A person chatting with Claude gets advance notice before using up what their plan allows in a five-hour session. As usage nears the plan's limit for that session, Claude displays a short message so the person knows the limit is close. That message is the usage limit warning, and its exact wording is "Approaching 5-hour limit."